**Troubleshooting: the Claude Tag API refuses a change to a Bundle**

*Applies to the Claude Tag API beta, available only to Claude Enterprise organizations.*

**Symptom.** A request that changes a Bundle's instructions, repositories, plugins, credentials, or domain entries returns status `400`, with one of four Bundle codes in `error.details.error_code`: `bundle_on_call`, `bundle_attachment_not_supported`, `cmek_operation_unsupported`, or `cmek_not_ruled_out`. The first two concern the Bundle itself, and this entry covers them. The other two concern customer-managed encryption keys (CMEK).

**Cause A: `bundle_on_call`.**

```text
bundle_id: the on-call bundle is edited in claude.ai
```

The Bundle is part of your organization's on-call setup. Make the change in claude.ai.

**Cause B: `bundle_attachment_not_supported`.** The Bundle has an attachment that the API doesn't support editing. Examples include:

- the organization
- an environment
- a member's account
- a project
- a member's one-to-one chat with Claude
- an Enterprise Grid as a whole

One form of the message reads as follows, with braces marking the part that varies:

```text
bundle_id: the bundle has an attachment this API doesn't support editing; its {plugins or credentials} are edited in claude.ai
```

Deleting this Bundle's credentials through the API still works. Every other change belongs in claude.ai.

**What won't help.** Resending the values that the Bundle already holds doesn't get past either code. In both cases the API rejects a request even when applying it would change nothing.